Monthly API credits for Claude Max, Ultra, and Team plans have four exclusions. They don't apply to interactive Claude Code in the terminal, IDE, desktop, or web. They don't pay for extra usage in Claude, Claude Code, or Claude Cowork. Claude on Amazon Bedrock, Google Cloud Vertex AI, or Microsoft Foundry is outside their scope. So is Claude usage in third-party apps that is billed through linked billing.